Two finance analysts open the same tagged workbook. Claude's pane in Excel declines to work with it for Imani, while Paul's pane works as usual. Imani is signed in with her company Claude account, and Paul's add-in runs through Amazon Bedrock.

The difference comes from how sensitivity label blocking is scoped. This beta feature for Enterprise plans keeps Claude from working with content that has chosen Microsoft Purview sensitivity labels. In Claude for Excel, PowerPoint, Word, and Outlook, the organization's blocked labels apply to members who are signed in to the add-in with an account in that Claude organization, as Imani is. Add-ins that use a third-party platform, such as Amazon Bedrock or a gateway, have their own settings.

Their administrator should check how each add-in is signed in and review the Bedrock add-in's settings separately.